A "bound to a different conversation" response is a 400 error tied to returned thinking blocks. Whenever a Messages API request sends a thinking block back, the API verifies that the system prompt, the tools, and the messages ahead of that block haven't changed. Claude Sonnet 5.6 returns this error by default when the verification fails. An identical request might go through on Claude Sonnet 5.5, so developers should check whether their code edits earlier turns before they switch models.